# Questions and answers: starting and returning to Claude Code sessions

**How do I reopen one particular conversation from the Claude Code CLI?**
Use `--resume` or `-r` with the session's ID or name, for instance `claude --resume auth-refactor`. The flag can also show an interactive picker for choosing a session.

**All I have is the transcript file. Is that enough?**
Yes. Give `--resume` the absolute path to the session's `.jsonl` transcript file where the ID would go.

**Can I choose the ID myself?**
`--session-id` makes the conversation use an ID that you provide. Only a valid UUID is accepted:

```bash
claude --session-id "550e8400-e29b-41d4-a716-446655440000"
```

**What about a session that has been running in the cloud?**
`claude --teleport` resumes a cloud session in your local terminal.

**I changed my `--append-system-prompt` text, ran `--continue`, and the old text still applies. Why?**
By default Claude Code records the system prompt on a conversation's first request and reuses it until the conversation is compacted. That is the `on` default of `--system-prompt-snapshot`, which holds where recording applies. While you iterate on wording, pass `--system-prompt-snapshot off` so the prompt is rebuilt on every request. The flag needs Claude Code v2.1.257 or later.

**Can a new session begin on a colleague's pull request without touching my checkout?**
Pass `--worktree` (`-w`) a `#<number>`, a GitHub pull request URL, or a GitLab merge request URL. Claude Code fetches it from `origin` and branches an isolated git worktree, a separate checkout, from it. Worktrees live at `<repo>/.claude/worktrees/<name>`. A plain name works too, as in `claude -w feature-auth`, and with no name Claude Code generates one.